**Does the storage move end the key setup?**

A satellite imagery startup uses Claude to write captions and encrypts its data on Anthropic-managed storage with a key that it holds itself. It plans to add a workspace that writes to its own bucket, and the developer fears that holding the key is possible only on the default storage.

Claude Platform calls this a customer-managed key: a key the organization holds in its own key management service and uses to encrypt its data. It is available with both arrangements.

On Anthropic-managed storage, it is one of the Enterprise Data Controls options. It is also available with Enterprise Frontier Safeguards (EFS), the beta Zero Data Retention offering that requires the organization's own bucket. Sealed Safety Data in that bucket (prompts, responses and model reasoning) is encrypted in Anthropic's format, and the team can't read it.